**Q: If the default model isn't available, `--model default` just errors out in Claude Code, doesn't it?**

That was the earlier behavior. Claude Code 2.1.332 changed `--model default` and a Default pick to move to an older model when that model isn't available, instead of stopping with an error. In auto mode, the move goes only to a model that auto mode accepts.

Microsoft Foundry has a floor on these step-downs. As of 2.1.332, Claude Sonnet 4, Opus 4 and Opus 4.1 count as retired there, so step-downs stop above them. A pin to one of those three models produces a warning that it was retired.